A mapping company's agent works across several very large repositories. Partway through a long session, its fetches and pushes begin failing with a `403`, although the token worked minutes earlier.

One cause to check on a self-hosted Claude Managed Agents server is `git.max_session_transfer_bytes` (`CMA_GIT__MAX_SESSION_TRANSFER_BYTES`). It caps the Git traffic that one server carries for one session, counting uploads and downloads together. The default is `8589934592` bytes (8 GiB). Once a session reaches the cap, the server refuses its next Git requests with a `403`.

The total isn't a lifetime figure: it restarts at zero each time a sandbox picks up the session.

To give heavy sessions more room, raise the value, or use `0` for no limit. Any nonzero value must be at least `1048576`.

```yaml
git:
  max_session_transfer_bytes: 17179869184
```

This example doubles the default to 16 GiB.